**Team** visibility is the sharing option for Claude Code sessions on Enterprise and Team plans, where the only other choice is **Private**. Other members of the sharer's claude.ai organization may be able to open a session shared this way. For a cloud session, recipients need access to each of its private repositories through their connected GitHub account. A Remote Control session differs, since members without repository access may be able to open its link.